**Q: I want to turn on telemetry when a session begins and delete temp files when it ends. I figured `SessionStart` would work in my Python agent's `hooks` option, but should it?**

No. The session lifecycle hook events in the Claude Agent SDK are TypeScript-only, so the Python SDK doesn't offer them as callbacks. In TypeScript you have three:

- `SessionStart` fires on session initialization, for example to initialize logging and telemetry.
- `SessionEnd` fires on session termination, for example to clean up temporary resources.
- `Setup` fires on session setup or maintenance, for example to run initialization tasks.

For your two goals, a TypeScript agent would register callback functions under `SessionStart` and `SessionEnd` in the `hooks` field of the `options` object passed to `query()`.